The web search tool on the Claude API carries a usage fee of $10 USD per 1,000 searches. That fee is charged in addition to tokens, so the content that searches generate is also billed at the standard token prices of the model in use. An application that runs 3,000 billed searches therefore owes $30 USD in search fees, plus whatever its tokens cost.